**Why a remote Cowork task may know details from earlier chats**

A Claude Cowork task can draw on something from the user's past conversations that was never written into any instructions. Two conditions make this possible: the task runs remotely, and Claude's memory is switched on. The feature at work is the memory that Claude keeps on its own. A user who needs certain information to be dependably present in later tasks shouldn't count on it, and should instead put the information in global instructions (a brief for all Cowork sessions) or work inside a project (a workspace for one stream of work).